A planned Claude model switch has a three-item checklist under preserved thinking, the feature governing reuse of earlier thinking blocks. First, look up whether the target model reads the current model's blocks, since even a more capable model may drop the reasoning. Second, confirm it accepts your thinking type, because an unaccepted type causes a 400 error. Third, keep the system prompt, tools and earlier messages the same, as a failed prefix check can bring a 400 error. The exception to the third item is a target model that doesn't accept system messages.